**Making a Claude Code subagent keep its own notes proactively**

For a Claude Code subagent to keep its persistent memory current on its own initiative, the direction to do so goes in the markdown file that defines the subagent. The text can tell it to write concise notes on team preferences, project constraints and the reasons behind key decisions. The subagent also needs a `memory` scope in its frontmatter, and auto memory must not be turned off.

```markdown
---
name: code-reviewer
description: Reviews code for quality and best practices
memory: project
---

Update your agent memory as you learn the team's preferences, project
constraints, and the reasons behind key decisions.
```